`ClientSession`, from the Python `mcp` package, holds the MCP session that a Claude Managed Agents (beta) self-hosted sandbox worker keeps open while it serves an MCP server's tools as custom tools. Passing it `read_timeout_seconds` sets a client timeout, which turns a hung tool call into an error result in place of a stalled call. The import of `streamable_http_client` requires `mcp` 1.24 or later.

```python
from datetime import timedelta
from mcp import ClientSession
from mcp.client.streamable_http import streamable_http_client

async with (
    streamable_http_client("http://mcp.internal.example.com:8000/mcp") as (read, write, _),
    ClientSession(
        read, write, read_timeout_seconds=timedelta(seconds=60)
    ) as mcp_session,
):
    await mcp_session.initialize()
```